A counterparty that refuses a consent required by the purchase agreement leaves an obligation unmet, and the matter should be escalated to outside counsel. One that has not answered outreach while the deadline approaches is marked at risk. Both flags appear beneath a tally of consents in five states (obtained, in negotiation, outreach sent, not started, refused) and a deadline shown with the days remaining. This is the Required Consents part of the status report that the integration-management skill in Anthropic's claude-for-legal corporate-legal plugin generates with `--report`.